**What SEP-2468 proposes for MCP authorization**

SEP-2468, a Final Model Context Protocol (MCP) proposal created on 2026-03-25, recommends that MCP authorization responses include an explicit issuer parameter, `iss`, and requires clients to validate it. The mechanism follows RFC 9207. Its goal is to mitigate authorization mix-up attacks, in which a client is led to associate a response with the wrong authorization server. The `iss` value binds each response to one authorization server identity, which lets an MCP client reliably detect and reject a response from an unexpected issuer in environments with multiple identity providers.